Marco handles finance at a small logistics company whose engineers call Claude through an API account. Looking over the output-token spend, he asks the engineering lead whether anyone can tell how much of it went to the model's reasoning as opposed to its visible replies.

The lead points him to an entry in Anthropic's claude.com changelog titled "See how many output tokens went to thinking," which is listed for API accounts. It announced that Messages API responses now break thinking tokens out of the output tokens a developer is billed for. The count appears in each response under `usage.output_tokens_details.thinking_tokens`.

Because that number is a portion of the billed output tokens, it answers Marco's question directly: the engineers can record it from their responses and report how many of the tokens they paid for were thinking tokens. For streamed calls, they take it from the final `message_delta` event.